A game studio's build engineer has a command called `/ship` that his whole team types from muscle memory to prepare a playtest build. Renaming it would mean updating the wiki and retraining a dozen people, but Claude Code's built-in `/ship`, which opens pull requests, now overrides it.

Claude Code lets him keep the name by turning off the built-in versions, for either `/ship` or `/steward`. It takes three steps:

1. Remove any `skillOverrides` entry that turns off his own command, such as `"ship": "off"`.
2. Turn off the built-in commands. For `/ship` only, set `"ship-local": "off"` under `skillOverrides` in a settings file (v2.1.333 or later). For both `/ship` and `/steward`, set the `CLAUDE_CODE_DISABLE_SHIP` environment variable to `"1"` in an `env` entry (v2.1.331 or later).
3. Restart Claude Code.